Working mostly from a terminal, the developer of a plant-care chatbot needs the address that identifies his AWS account as a token signer, and he would prefer not to hunt through console menus for it.

That address is the account's STS issuer URL. Workload Identity Federation, which lets an AWS workload exchange an AWS-signed OIDC token for Claude API access, needs it when the federation issuer is registered with Anthropic. Outbound web identity federation has to be enabled for the account first. After that, Python with `boto3` retrieves it:

```bash
python3 -c "import boto3; print(boto3.client('iam').get_outbound_web_identity_federation_info())"
```

The AWS console shows the same value on the **IAM > Account settings** page, in the **Get Token Issuer URL** field. The URL has the form `https://<uuid>.tokens.sts.global.api.aws` and is unique to the AWS account.